To restrict web reading for all agents on a self-hosted Claude Managed Agents server at once, an operator adds web tool settings and applies the change. Doing so enables the `web_search` and `web_fetch` tools as well, even if only one such limit is added. Three settings behave this way: `web_tools.allowed_domains` and `web_tools.blocked_domains` for domains, and `web_tools.max_content_tokens` for how much of each fetched page the model reads.